"Turn everything to the top setting, just to be safe," says the lead of a bioinformatics group whose Claude Fable 5.2 agent rewrites a sprawling genome-assembly pipeline over many hours. The same agent also fixes small typos in config files.

The setting in question is effort, which controls thinking depth, and a blanket maximum is not the recommended use. Claude Fable 5.2 defaults to `high`, where most of its capability gain is already present. Above that are two levels with narrow purposes:

* `xhigh` is for the hardest long-running coding and agentic work, and only where a gain has been measured. The pipeline rewrite is a candidate: run it at `high` and `xhigh`, compare, and step up if the results improve.
* `max` is reserved for measuring the model's ceiling and for the rare task where time and tokens don't matter.

The typo fixes meet neither condition.